**After restarting my Claude eval, the cases that timed out never ran again. Resume bug?**

Check whether your runner wrote the timeouts into `results.jsonl`. A runner built with `/claude-api build-eval` resumes on the `(case, rep)` key, meaning the case plus its repeat number, and skips any key that already has a row. A row for a timed-out attempt occupies that key, so every later resume passes over the case.

It also distorts the score, because a plumbing problem gets counted as if the model had failed. Any attempt that died before producing a scorable output, whether from a timeout, an API error after retries, a tool exception or a grader crash, must stay out of `results.jsonl`. Log it in the `errors.jsonl` sidecar, which leaves the key free for a re-run.